The Clinical Trial Protocol skill in anthropics/healthcare closes its workflow with steps 4 and 5. Step 4, Operations, writes protocol sections 9-12, which cover assessments, statistics and regulatory content, to `04_protocol_operations.md`. Step 5, Concatenate, then combines all sections into the final protocol, saved as `protocol_complete.md`. The README describes the skill's protocols as preliminary only.